**What quick tests show that a Zoom Video SDK React Native integration basically works?**

Three quick probes are listed in the Video SDK React Native preflight runbook of the partner-built Zoom plugin for Claude, found in anthropics/knowledge-work-plugins:

- Token issuance and the join flow succeed once, end-to-end.
- Audio and video publish-subscribe operations complete with the callbacks you expect.
- Leaving and rejoining works without leaked listener or stream state.

Together they cover getting into a session, exchanging media within it, and getting out and back in cleanly. The runbook as a whole is meant to be used before deep debugging, and these probes are part of that preflight pass.